Structured outputs, configured with `output_config.format` in the Claude API, replace a forced tool call whose only purpose was to extract JSON. The replacement matters on models that return a 400 for `tool_choice` `{"type": "any"}` and `{"type": "tool", "name": ...}`, including Claude Opus 5.6, Claude Sonnet 5.5, and Claude Fable 5.1. On those models, code that forced a tool just to obtain JSON should switch to structured outputs.